**Finding versions and digests for Claude Enterprise MCP tunnels**

*I've run plenty of infrastructure, and before an upgrade I like to know exactly which release I'm moving to. Do Claude Enterprise MCP tunnels publish anything beyond a version number?*

Yes. Releases for MCP tunnels in Claude Enterprise are listed with digests as well as versions. You can look up both on the Releases page at https://platform.claude.com/docs/en/agents-and-tools/mcp-tunnels/claude-enterprise/releases.

The upgrade procedure is a separate topic. Migration guidance, at https://platform.claude.com/docs/en/agents-and-tools/mcp-tunnels/claude-enterprise/migration, explains how to upgrade a release or leave research preview. Use the release list to identify a version and its digest, and follow the migration guidance to carry out the upgrade.